A vineyard's harvest-planning tool calls Claude on Amazon Bedrock (`bedrock-runtime`) through the PHP SDK's `Anthropic\Bedrock\Client`. The developer wants to stamp a header on each call and send a second try in some cases, and has started reading up on how to re-sign modified requests by hand.

That work is unnecessary. In the Anthropic PHP SDK, a middleware receives the request and `$next`, the closure that runs the rest of the chain. The SDK refreshes access tokens and signs or authorizes cloud-platform requests inside the innermost `$next`, which is after the middleware's edit:

```php
$stamp = function ($request, $next) {
    return $next($request->withHeader('x-trace-id', bin2hex(random_bytes(8))));
};
```

The signature therefore covers the changed request. Signing happens again on each call to `$next`, so a follow-up request from the same middleware gets signed afresh.